**I overrode one plugin's org-wide setting by mistake. How do I make it inherit from its marketplace again?**

Remove the organization-wide setting. In the Claude Enterprise Plugins API, an organization-owned plugin follows its marketplace's default installation setting until an organization-wide value is set for it. Setting that value ends the inheritance, and removing it returns the plugin to the default.

Removal uses `DELETE /v1/organizations/plugins/{plugin_id}/installation_settings/{target}` with the organization as the target, and it needs the `write:plugins` scope. Check the marketplace default before you do this: it is `not_available` unless someone has set one, so the plugin would return to that value. Afterward, the plugin's `organization_installation_preference_inherited` field tells you whether its organization-wide value comes from the marketplace's default.